Chaining prompts means running a complex task through Claude as several prompts in place of one. The developer breaks the task into smaller, consistent subtasks and gives each prompt exactly one of them to cover. The result Anthropic attributes to this approach is fewer inconsistency errors across scaled workflows. It sits among the prompting techniques for increasing output consistency, alongside specifying the output format, constraining with examples and using retrieval.